**Q: We found a dozen spots where our app changes conversation history between Claude API calls and invalidates earlier thinking blocks. Do we have to rip all of them out? Some are features.**

No. In a preserved-thinking migration, where the goal is keeping replayed `thinking` blocks valid, the treatment depends on intent. Accidental edits, such as an unneeded timestamp in the system prompt, get removed outright. Deliberate edits, such as a compaction the product depends on, get replaced by their append-only form, which adds to the conversation without altering what was already sent. A mode's instructions delivered as an appended message are one example. When a deliberate edit has no append-only form yet, measure its effect and then decide what to do with it.